Oluwaseun mistyped the address of an analytics server, and Claude Code gave up immediately. Another server of his, whose short-lived token comes from a helper, was tried again after rejecting his credential. The difference looks arbitrary to him.

Both are HTTP servers using the Model Context Protocol (MCP). Claude Code retries a failed first connection up to three times for transient errors such as timeouts. It does not retry an authentication or not-found error, because resolving one requires a configuration change. Oluwaseun has to correct the mistyped address himself.

The second server falls under the exception. When a `headersHelper` is the server's only source of the `Authorization` header, Claude Code retries an authentication error anyway. It re-runs the helper on each attempt, so a later attempt can pick up a fresh credential.